**Higher usage totals for a Claude Enterprise organization**

A Claude Enterprise organization may see larger usage numbers after migrating to the beta Usage and Cost Analytics API. Cowork, text chats in Claude, and Claude Code in the terminal are among the products now counted that the legacy usage report omitted. The organization's rows also show `null` for both `workspace_id` and `api_key_id`. Staying on the older route isn't an option, because Claude Enterprise organizations don't have access to `/v1/organizations/usage_report/messages` or `/v1/organizations/cost_report`.